**Designing a database table for Claude API citations. Which columns can I count on for every row, regardless of citation kind?**

Four fields appear on all citation objects: `type`, `cited_text`, `document_index` and `document_title`. The `document_index` value tells you which document is cited, counting from 0. Beyond those four, each citation has one start field and one end field whose names depend on `type`:

- `char_location` (plain text documents) uses `start_char_index` and `end_char_index`.
- `page_location` (PDF documents) uses `start_page_number` and `end_page_number`.
- `content_block_location` (custom content documents, which you chunk yourself) uses `start_block_index` and `end_block_index`.

If you store these in generic start and end columns, keep `type` next to them, because pages count from 1 while characters and blocks count from 0. All three end values are exclusive.